**What setup does the NightVision plugin from the Claude marketplace need, and what do I type first?**

Using the NightVision plugin takes two setup steps: install the NightVision CLI, then authenticate with your API token. After that you give it natural-language prompts for the security task you want done. To review findings, try "Triage the results from my latest NightVision scan". For API documentation, "Extract an OpenAPI spec from this codebase" is an example prompt. To put scanning in a build pipeline, use "Add NightVision scanning to my GitHub Actions pipeline".